When the contents of a directory cannot be listed, there is no way to find what a pattern matches inside it. On Linux, Anthropic Sandbox Runtime (srt) responds by denying the entire directory and re-opening nothing under it, even paths named in `allowRead` or `allowWrite`. An untyped entry that cannot be looked at, and so might be a directory, gets equal treatment. If a `denyRead` entry itself cannot be inspected (say its parent is readable but not searchable) or leads to `/`, the nearest directory above it is hidden.